The policy check in the claude-quickstarts `openshell/` demo confirms that the NVIDIA OpenShell sandbox confined the Managed Agents session. Writes to `/workspace` and `/tmp` succeed. `/etc/hi.txt` gets `Permission denied`, `example.com` gets `curl: (7) Failed to connect`, and `/v1/models` gets a 403 with `"error":"policy_denied"`. Those three failures are the demo working, not bugs to fix. OpenShell's record of the two network denials is read as follows, with `$sandbox` looked up as the README shows:

```
openshell logs "$sandbox" --source sandbox -n 500 | grep -E 'ALLOWED|DENIED' | grep -v SSH:
```